Claude fast mode has three price levels, quoted in USD per million tokens (MTok). Claude Fable 5.2 and Claude Mythos 5.2 cost $16 for input and $80 for output. Claude Opus 5.6 and Claude Opus 5.5 cost $8 for input and $40 for output. Claude Opus 5, where fast mode is in research preview, costs $10 for input and $50 for output. On Claude Models on Google Cloud (Google managed), Google Cloud sets fast mode prices.